**Downloading an Artifact version made of several files**

When one version of an Artifact consists of more than one file, the Claude Compliance API can package those files into a ZIP archive in a single response. This does not work for Claude Docs or Claude Sheets (`artifact_type` of `claude_docs` or `claude_sheets`). For other Artifacts, the archive is requested by adding the query parameter `multi_file_format=zip` to the version download:

```
GET /v1/compliance/apps/code/artifacts/{artifact_id}/versions/{version_id}?multi_file_format=zip
```

Other versions can still arrive as a single file, so a client checks whether the file name in `Content-Disposition` ends in `.zip`.